To see which organizations, databases or branches a user has in PlanetScale, Claude can call `planetscale_list_organizations`, `planetscale_list_databases` or `planetscale_list_branches`. Retrieving one of them is the job of `planetscale_get_organization`, `planetscale_get_database` or `planetscale_get_branch`, and a branch's schema comes from `planetscale_get_branch_schema`. All seven of these tools belong to the PlanetScale connector in the Claude marketplace, which provides authenticated access to a user's Postgres and MySQL databases.